A warehouse supervisor at a logistics firm spends much of her day chatting with Claude about schedules and reports, and she is tired of switching windows whenever she needs a day off or has a fuel receipt to submit. Her company runs its HR on Darwinbox. The Darwinbox plugin, listed in the Claude marketplace, covers this kind of work: from Claude, a user can apply for leave, track attendance, manage hiring and onboarding, file expenses and more in Darwinbox. She adds it with the "Add to Claude" button on the listing. The plugin works with her existing Darwinbox permissions, so what she can do from Claude follows the role she already holds in Darwinbox.